**Q: Why does the Claude Cookbook use ad copy, of all things, to demonstrate orchestrator-workers? Couldn't I just hardcode three writing styles?**

You could, but hardcoded styles produce the same variations whatever the product is. Orchestrator-workers is a pattern in which a central LLM decides at runtime which subtasks to give to worker LLMs, and the recipe shows it by generating several styles of marketing copy for a product. The use case fits for three reasons. Different products benefit from different marketing angles. The best variations depend on the product's features and target audience. The orchestrator can also adapt its strategy to the input instead of following a fixed template. If your subtasks really are predictable and can be defined in advance, simpler parallelization is the better choice.